**Q: When I render shares with the Zoom Video SDK for Windows, I figure a shared screen should be letterboxed so nothing is cut off, and a shared camera can fill the window. Does that match the recommended settings?**

It does. The Zoom plugin's Windows screen share guide (anthropics/knowledge-work-plugins) pairs the aspect modes the same way. `ZoomVideoSDKVideoAspect_Original` suits screen shares because it letterboxes with no crop and shows all the content. `ZoomVideoSDKVideoAspect_PanAndScan` suits camera shares because it fills the window, though it may crop the edges.

```cpp
// For screen share - show all content
ZoomVideoSDKVideoAspect_Original  // Letterbox, no crop

// For camera share - fill window
ZoomVideoSDKVideoAspect_PanAndScan  // May crop edges
```

You pass the chosen value as the second argument to `subscribeWithView` on the share canvas, after the window handle.